A travel marketplace runs services in many languages, and each team has started writing its own HTTP wrapper to reach Claude through Google's Agent Platform. The platform lead would like to replace those wrappers with supported code.

The Anthropic client SDK supports Claude Models on Google Cloud (Google managed), and each language has its own entry point. Python and TypeScript teams use `AnthropicVertex`. In C#, the class is `AnthropicVertexClient`, while Go developers call `vertex.WithGoogleAuth()`. Java provides `VertexBackend`. The PHP name is `Anthropic\Vertex\Client`, the Ruby name is `Anthropic::VertexClient`, and Rust offers `vertex::Client`.

Every one of these names contains "Vertex" or "vertex", which is the word to look for when searching for the right client. Each team installs the package that provides its entry point. The SDK also handles the model and version differences from the Messages API, which removes that work from the wrappers.